`result` and `deny_message` are the fields of a Claude Managed Agents `user.tool_confirmation` event that express the client's decision on a tool call. `result` takes `'allow'` or `'deny'`. `deny_message` is optional, goes only with `result: 'deny'`, and is surfaced back to the agent so the model learns why the call was refused. In TypeScript:

```ts
await client.beta.sessions.events.send(session.id, {
  events: [{
    type: 'user.tool_confirmation',
    tool_use_id: event.id,
    result: 'deny',
    deny_message: 'Do not delete files in this task.',
  }],
})
```